Reviewing a balance check for a DAO's treasury, a volunteer bookkeeper looks at a row for tokens sitting in a liquidity pool. She wants to know two things at a glance: that the row is a pooled holding, and whether the books agree with the outside figure.

The report produced by the tres-asset-balance-validation skill, in the TRES Finance plugin for Claude Code, answers both on the same row. The skill compares TRES Finance amounts with DeBank amounts. A DeFi position row that has a TRES match carries two badges: a purple `POSITION` badge, and a match-status badge reading `MATCH`, `MINOR` or `MAJOR`. The status follows the size of the delta, meaning the percentage difference between the two amounts: under 1% is a match, 1–10% is minor, and above 10% is major. The dual badge applies only when TRES data exists for that position.